Application kind determines which wait the `/claude-api latency-optimize` workflow assumes matters when a developer hasn't named one. Four kinds of Claude application have a default. A chat or agent whose user wants the finished result gets the whole task's time. A voice turn or a streaming chat gets time to first visible output, where voice counts only the first text. A machine caller with a deadline gets the whole call at a high percentile, compared against the deadline. A job with a finish time gets the whole job's wall-clock time at production's concurrency. The default is stated as an assumption.